An invoicing assistant for freelancers connects to an accounting service. The service is up and responding, yet the agent can't use its tools, and the developer needs to narrow down why.

Claude Managed Agents (beta) signals this with a `session.error` event of type `mcp_authentication_failed_error`, meaning that authentication with a Model Context Protocol (MCP) server failed. It has three causes:

- The server rejected the credential from the attached vault, the registered credential collection passed in `vault_ids`.
- The server demanded authentication, but no matching credential was configured.
- Refreshing an OAuth token failed.

For the second cause, she should compare the credential's `mcp_server_url` with the `url` declared in the agent's `mcp_servers`. A different path, subdomain or non-default port prevents a match, and the connection is then tried unauthenticated. The event's `mcp_server_name` shows which server to inspect.